**Quick one: which MCP tunnel chart values deal with node taints?**

Two values in the Claude Enterprise MCP tunnel Helm chart cover this case. `tolerations` is the value for Kubernetes nodes that carry taints. Add `nodeSelector` as well when you want to keep the pods on those nodes.

Both go in `values.yaml`. If either key is already in the file, edit it in place, because Helm keeps only the last block of a repeated key and doesn't warn you. On an install that is already running, apply the change after you edit. Running `helm show values` with the chart address shows these values along with the rest.